With a limited testing budget, the maker of a Claude-powered language-practice partner has to choose among graded conversation sets: restaurant role-plays, job interviews and free chat. She is tuning how it uses notes about a learner's past mistakes.

For a choice like this, the `/claude-api hillclimb` workflow, which repeatedly edits a Claude app and reruns a fixed eval, favors the eval or slice with the most signal per token. Three properties decide it:

- **The mechanism drives the score.** Switch off the notes and rerun; a score that barely drops isn't measuring them.
- **Variance is low at small rep counts.** If repeated baseline runs swing widely, a win looks the same as noise.
- **The mechanism is inspectable.** A written-and-reused artifact or a tool-call trace shows why a variant won.

She should climb on the set that best meets all three.